Whenever a verb is missing from its lookup table, the log converter at a yacht charter agency quietly labels the event an update. That shortcut would mislabel any new kind of operation in Anthropic's `org_security_control_attestation_updated` activities, the Compliance API records about attestations (a person's statement about a security control).

Anthropic's mapping to the Entity Management class (3004) of the Open Cybersecurity Schema Framework (OCSF) 1.6.0 defines a proper fallback. The known `action` values are `attested`, `changed`, `renewed`, `cleared` and `lapsed`. For any other value, set `activity_id` to `99` (Other), set `type_uid` to `300499`, and put the `action` value itself in `activity_name`. As with every attestation activity, `action` is also copied unchanged into `unmapped.action`. The developer replaces the update default with this branch, and an unknown verb stays readable in the stored event.